An administrator searching the audit log export for a change to cookie import in Claude's built-in browser will not find a dedicated event for it. The record is kept elsewhere, provided that the organization has the Compliance API turned on. There, each change to **Import cookies from other browsers**, the setting in **Organization settings > Capabilities**, shows up as `built_in_browser_data_import_enabled`.